**I call `query()` in the Claude Agent SDK with no special options. Which skill folders get picked up? My working directory is a subfolder of the repo.**

With default `query()` options, the SDK loads two filesystem setting sources, user and project. That makes Agent Skills available from these locations:

- `~/.claude/skills/`, which holds your personal skills
- `<cwd>/.claude/skills/`, under the working directory
- `.claude/skills/` in any parent directory of `<cwd>`, going up as far as the repository root

Running from a subfolder is therefore fine: a skill kept in `.claude/skills/` at the repository root is still found. This describes the defaults only. Once you set `settingSources` (TypeScript) or `setting_sources` (Python) yourself, only the sources you list apply, so include `'user'` and `'project'` to keep these locations.